**I'm writing the container spec for the browser that Claude will drive. Which volumes, environment variables, and profile should go in?**

Very little. For the beta browser toolset in the Claude Python and TypeScript SDKs, build the container or VM like this:

- **Volumes:** Mount nothing from the host except the upload and download directories you configured. If you configured none, mount nothing.
- **Other tools:** The browser shares no filesystem with any other tool Claude can call.
- **Environment:** Keep credentials out of it.
- **Profile:** Start from a fresh browser profile.

These go together with the basic isolation setup, which is one dedicated, minimal-privilege container or VM per session, with the browser running as a non-root user.